**Rewritten commands stay sandboxed**

A permission hook or SDK host can alter a command in the course of approving it. Starting with Claude Code 2.1.326, dated November 16, 2026, the altered command remained inside the sandbox whenever the original had been checked as a sandboxed command. An approver that does not want the rewritten command kept in the sandbox can add `dangerouslyDisableSandbox: true`.